**Decision guide: choosing a template when the count turns on reliance**

Anthropic's claude-for-legal repository contains a claim-chart skill within its Litigation Counsel plugin (`litigation-legal`). The skill's `element-templates.md` offers baseline element lists, and the template to use is the one that matches the pleaded count. Promissory estoppel and fraud both include reliance, yet they ask for different things. Either list must be checked against local law before mapping.

**Is the count promissory estoppel?** Use the template based on Restatement (Second) of Contracts § 90. It has four elements:
- a promise that is clear and unambiguous
- reliance by the promisee that is reasonable and foreseeable
- actual reliance, to the promisee's detriment
- injustice that can be avoided only by enforcing the promise

**Is the count fraud or intentional misrepresentation?** Use the template based on Restatement (Second) of Torts § 525 and CACI 1900, a California pattern jury instruction. It has five elements:
- a misrepresentation of material fact, or an actionable omission
- scienter, meaning knowledge of falsity
- intent to induce reliance
- justifiable (or reasonable) reliance
- damages proximately caused by the reliance

The fraud list examines the defendant's knowledge and intent, which the promissory estoppel list does not name as elements. Its caveat adds that Fed. R. Civ. P. 9(b) and most state equivalents require fraud to be pleaded with particularity, and that some jurisdictions distinguish an affirmative misrepresentation from an omission, the latter actionable only where a duty to disclose exists.

**Does no template fit the count?** The library says of itself that it "is not exhaustive; it covers the recurring ones." For a count it lacks, map straight from the jury instruction, statute, or complaint allegations.